Internal owners is step 7 of the `/matter-intake` skill in the litigation-legal plugin (anthropics/claude-for-legal). It asks which internal stakeholders are involved in a new matter, drawing them from the landscape part of the plugin's CLAUDE.md config file. The roles listed are a business lead, an HR partner if the matter concerns employment, a comms contact if there is reputational risk, the CISO if data or cyber is involved, and any others.